Configuration of an MCP tunnel in Claude Enterprise is made up of proxy settings and chart values. An MCP tunnel is a path through which Claude reaches an MCP server, and a running tunnel is set up with Helm or with Docker Compose. Setting up OAuth sign-in through a tunnel requires a configuration that you can edit, along with a route to the MCP server. The Configuration reference for Claude Enterprise MCP tunnels covers both the proxy settings and the chart values.